The billing contact's inbox is where payment starts for some Claude Enterprise organizations: an email arrives with the invoice and a secure link for paying it, and the invoice itself states the payment terms. Both seat invoices and monthly usage invoices come this way, with no automatic charge to a saved card unless the Anthropic account manager has arranged automatic payment. This is the invoicing process on sales-assisted Enterprise plans.